**Q: `$ref` works in Claude structured outputs, so an org chart where each employee has a `reports` list of employees should be fine?**

That particular shape won't work. Schemas for structured outputs in the Claude API (JSON outputs and strict tool use) do support `$ref`/`$defs`, as well as `anyOf`, `allOf`, `enum` and `const`. Recursive schemas are not supported, and an employee definition that contains employees is recursive. Flatten the chart instead and let each record point to its manager:

```json
{
  "type": "object",
  "properties": {
    "staff": {"type": "array", "items": {"$ref": "#/$defs/person"}}
  },
  "required": ["staff"],
  "additionalProperties": false,
  "$defs": {
    "person": {
      "type": "object",
      "properties": {
        "id": {"type": "string"},
        "manager_id": {"type": ["string", "null"]}
      },
      "required": ["id", "manager_id"],
      "additionalProperties": false
    }
  }
}
```

Your code can rebuild the tree from those IDs.